**What is lost when old screenshots are pruned**

Deleting an old screenshot leaves no record of it, whereas summarizing a conversation retains a written account of events. For this reason the README of computer-use-best-practices, a quickstart in Anthropic's claude-quickstarts repository, says summarization preserves more information than image pruning. The practical consequence concerns the moment just after a rollover, when the kept-image count falls back to its floor: enough screenshots must remain to give the model the visual context it needs. The README's advice is to set that floor high enough through this field:

```python
cfg.image_prune_min
```